# Style guide for result text in Claude async tools

With async tools on the Claude Messages API, a slow call's outcome arrives late, as a second `tool_result` that reuses the call's `tool_use_id`. These rules cover what a Python application writes in such results.

**Name the work again.** Anthropic's example loop on `claude-opus-5-6` repeats the package name, which can help Claude tell calls apart when several are running.

**Mark only failures.** A successful final result has `content` and omits `status`. A failed one sets `"status": "failed"` and states the work, the error type and the message. A block can't carry both `status` and `is_error`.

**Distrust tool output.** Say where the text came from and escape its angle brackets. An error that quotes the output needs the same escaping. For a risky tool, verify the approval and the input values against your own records before any work begins.

```python
def escape(text):
    return text.replace("<", "&lt;").replace(">", "&gt;")

ok = {"type": "tool_result", "tool_use_id": tool_use_id,
      "content": f"Output of the tests of {package}:\n" + escape(output)}
failed = {"type": "tool_result", "tool_use_id": tool_use_id,
          "content": f"{package}: {type(error).__name__}: {escape(str(error))}",
          "status": "failed"}
```

**Keep wait answers short.** The `wait` tool is what Claude calls when it has nothing to do until a result arrives, and your application answers it with a plain `tool_result`. Anthropic's Python loop picks among three sentences:

| Situation | Content |
| --- | --- |
| Late results were collected | "A result arrived." |
| None, but calls are running | "No news. The wait ended after N seconds." |
| Nothing is running | "No call is running." |

N is the number of seconds that the wait was held.

**Order the blocks.** Start the `user` message with the results for the calls in the latest response, the wait answer included, and put late final results after them.